What did an eval of a Claude app actually spend? In the `/claude-api build-eval` workflow the runner only logs the raw inputs: `model` and `usage` for the app's call, and `judge_model` and `judge_usage` when a model does the grading. Prices are applied later, counting cache writes at 1.25× input. Without the judge pair, as much as half of a model-graded eval's spend goes unseen. The derived result is `cost_usd`.